A preflight pass over a Zoom Meeting SDK app in React Native can follow a fixed sequence. It starts by confirming the integration surface, then the required credentials, the lifecycle order, the event and state handling, and the cleanup and upgrade posture. After those confirmations come quick probes, a fast decision tree and finally documentation checkpoints. This ordering is the one laid out in the Zoom plugin's Meeting SDK React Native 5-Minute Preflight Runbook for Claude.